# Worked example: from Slack bug report to reviewed pull request

A product team keeps its code on GitHub, discusses bugs in Slack, and is on a Claude Team plan. Its developers already use Claude Code, Anthropic's agentic coding tool, in the terminal and in VS Code. The lead wants three chores handled outside the editor. That is within reach, because Claude Code integrates with chat, CI/CD, and browser workflows in addition to its Terminal, VS Code, JetBrains, Desktop, and Web surfaces.

**Chore 1: bug reports sit in Slack.** The lead picks Claude Tag, the best option for routing bug reports from Slack to pull requests. A teammate mentions `@Claude` in Slack with the bug report and gets a pull request back. The plan matters here: Claude Tag is offered on Team and Enterprise plans, and this team qualifies through its Team plan.

**Chore 2: every pull request should get reviewed.** The requirement is automatic code review on each PR, and the feature matched to it is GitHub Code Review.

**Chore 3: new issues need triage.** Automating issue triage and PR reviews in CI is the job of the GitHub Actions integration or the GitLab CI/CD integration. This repository lives on GitHub, so the lead chooses GitHub Actions. A team running its pipelines on GitLab would choose GitLab CI/CD for the same work.

The final setup has three parts: Claude Tag for Slack intake, GitHub Code Review for every PR, and GitHub Actions for triage.